**My manager thinks turning on our own Google KMS key will re-encrypt everything already sitting in our Claude workspace. Is she right?**

She isn't. With customer-managed encryption keys (CMEK) on Claude Platform, data that a workspace already holds stays under Anthropic's key. Using a Google Cloud KMS key with that workspace doesn't move the earlier data to your key.

That's the reason a new workspace is the ideal choice: it has no prior data left under Anthropic's key. Whichever workspace you pick, it must be one that retains data. Choose carefully, because attaching a key to a workspace can't be undone, and you can't remove the key from the workspace or replace it.